Priya maintains a frontend repository and runs a nightly script that asks Claude Code to clean up lint warnings. She keeps adding tool names to a growing list so the run won't stall, and she wants one setting that covers the whole session.

Claude Code's `--permission-mode` flag does this for non-interactive runs started with `claude -p`. A permission mode is a baseline that decides how tool calls get approved for the entire session, as an alternative to listing individual tools with `--allowedTools`. The modes include `auto`, `dontAsk` and `acceptEdits`. Since Priya's job mostly rewrites files, `acceptEdits` suits it, because Claude then writes files without a permission prompt:

```bash
claude -p "Apply the lint fixes" --permission-mode acceptEdits
```

Under this mode, shell commands outside the read-only set and the common filesystem commands still need an `--allowedTools` entry or a `permissions.allow` rule.